A 1M context window, pricing of $4/$20 per Mtok (million tokens) and cache reads at $0.20/Mtok were the figures Anthropic's Claude Code changelog gave for the new default Opus model in release 2.1.280. That model was Claude Opus 5.5, identified as `claude-opus-5-5`. A later release, 2.1.354, added Claude Opus 5.6 and made it the default Opus on most plans and providers.